**Why a custom transport never runs**

The request counter on a cooking-school enrollment bot reads zero, although Claude is clearly answering students. The counter lives in a custom transport, the object passed to the HTTP client as `transport`. It worked until last week, when a colleague added a `proxy` argument to the same `DefaultHttpxClient`.

Nothing is wrong with the counter. In the Anthropic Python SDK, when `DefaultHttpxClient` receives both `proxy` and `transport`, the proxy takes precedence: requests travel through it and the transport goes unused.

The developer has to decide which of the two this client needs. Keeping the proxy means dropping the unused `transport` argument and counting requests elsewhere in the app:

```python
from anthropic import Anthropic, DefaultHttpxClient

client = Anthropic(
    http_client=DefaultHttpxClient(
        proxy="http://my.test.proxy.example.com",
    ),
)
```

Keeping the counter in the transport means not passing `proxy` alongside it.